Each `span.outcome_evaluation_end` event in Claude Managed Agents (beta) normally means the grader has finished one iteration of an outcome, the task that the agent works on against a rubric. The payload includes six fields of note: `outcome_evaluation_start_id`, `outcome_id`, `iteration`, `result`, `explanation` and `usage`. Among them, `result` controls the next step, such as another iteration or the session going `idle`. The event also appears with `result: "interrupted"` after a `user.interrupt`, even when no evaluation had started.